Ravi manages the outbound firewall at a logistics firm that denies all traffic by default. Staff will soon ask Claude about their Outlook mail and SharePoint files, and he needs to know which destinations to open.

That access comes from the remote Microsoft 365 connector, a service Anthropic hosts for Claude Desktop on 3P. On top of the base egress hosts that Claude Desktop already requires, Ravi allows outbound HTTPS to two more:

- `login.microsoftonline.com`, for Microsoft Entra sign-in
- `microsoft365.mcp.claude.com`, for the connector service

Where a deployment has its own connector hostname, as FedRAMP and GovCloud deployments do, that hostname replaces the second entry. Ravi can leave `graph.microsoft.com` off this list. The connector service calls Microsoft Graph from Anthropic's infrastructure, so user devices need no egress to Graph for this connector.